**Three sessions, three outcomes: where usage lands in a report by project**

Two questions settle where usage appears when Claude's usage and cost analytics API reports by project (beta, header value `analytics-usage-cost-2026-08-24`). Did the usage have a project when it occurred? If not, did it occur before December 15, 2026 (UTC)?

**Session A** ran with a project assigned at the time of use. Its usage stays in that project, whatever the date.

**Session B** is a chat in Chat and Cowork unified, which brings Cowork's features into claude.ai chat. It ran in January 2027 with no project assigned. Usage like this can be unassigned, as can usage in a Cowork session started on claude.ai and usage from before a session was added to a project. January is past the cutoff, so B's usage stays in the rows with no project.

**Session C** ran on December 3, 2026, and was added to a project a few days later. Its December 3 usage was unassigned and is older than the cutoff, so the special rules apply:

- It can be listed under the project that the session had when the data was last calculated, provided that the project's ID starts with `claude_proj_`. With any other ID, such as the `chan_` ID of an upgraded project, it's in the rows with no project.
- It isn't fixed there. A past month's split by project can be calculated again, moving the usage into a project for the first time, into a different project, or back to no project.
- After a move, its tag value is the one that the new project had when the usage occurred. If that project's `cost_code` was `CC-4410` on December 3 and changed later, the moved usage reports under `CC-4410`.